Figures pasted from an email look like ordinary numbers, yet the calculations in a corporate controller's valuation spreadsheet refuse to use them and return an error. He wants to know what kind of problem this is before he starts rewriting formulas.

The cells show #VALUE!, one of three error values covered by the DCF Model Troubleshooting Guide. That guide is part of the dcf-model skill, in the model-builder plugin of Anthropic's anthropics/financial-services repository, and DCF is short for discounted cash flow. It attributes #VALUE! errors to a wrong data type in a calculation, specifically text instead of a number.

The guide's solution concerns the inputs: "Verify all inputs are formatted as numbers". The controller therefore goes through the input cells that feed the failing calculations, including the pasted ones, and confirms that each is formatted as a number and not held as text.